**`BetaToolRunner`: status, role and import**

`BetaToolRunner` belongs to the Anthropic Go SDK and is in beta. It drives the tool use conversation loop with Claude automatically, which spares the developer from coding that loop, and it is recommended over a manual loop. Tools for it are built with the `toolrunner` package, which is imported alongside the main SDK package:

```go
import (
    "github.com/anthropics/anthropic-sdk-go/v2"
    "github.com/anthropics/anthropic-sdk-go/v2/toolrunner"
)
```

A manual loop still fits when a person must approve a tool call first, or when the program needs custom logging or conditional execution.